A producer at a small history podcast records every interview on Riverside and has started using Claude for the show's other work. Before she connects anything to Claude, she wants to know whether a ready-made connection exists for her recording platform and whether Anthropic has marked it in any way.

One does exist. The Claude marketplace lists a plugin named Riverside, made for the Riverside podcast and recording platform, and the listing carries the label "Anthropic verified". Its page is at claude.com/marketplace/plugins/riverside. That address is where she can confirm both points: the plugin is for the platform on which her interviews are already recorded, and it holds the verified label. According to the listing, the plugin covers browsing recordings, searching transcripts, managing content, and publishing clips to YouTube, TikTok, and Instagram.